Assessing broader market conditions by studying sector trends and credit risk signals is described on the Claude marketplace as Market Analysis. Evaluating relative value and risk with the help of data-driven assessments is described there as Investment Research. Both descriptions come from the listing for Moody's Credit MCP, which names them among the six purposes it serves.